**Saving every generated file under a prefix**

After a beta Skills request returns, three jobs remain: finding the file IDs, writing the files to a folder, and confirming what arrived. The October 14, 2025 Claude Cookbook Skills tutorial does these in Python, and a prefix of `"budget_"` yields `outputs/budget_*.xlsx` for its Excel example.

```python
from file_utils import download_all_files, extract_file_ids, print_download_summary

file_ids = extract_file_ids(response)
results = download_all_files(client, response, output_dir=str(OUTPUT_DIR), prefix="budget_")
print_download_summary(results)
```

In that order, the jobs belong to `extract_file_ids`, `download_all_files` and `print_download_summary`. All three are imported from `file_utils`, the cookbook's own local helper module.